**Q: My custom Claude Code commands are in `.claude/commands/`. Is that still where they go? And how do I see everything that's available?**

That path is now the legacy location, though it still works. Custom commands are skills, which your team defines at:

```
.claude/skills/<name>/SKILL.md
```

In Claude Code, a command is any input that starts with /. Built-in commands control the session, and custom ones come from those skill files.

To see what you have, type `/` on an empty prompt. It shows every command available in your setup, including custom, plugin and MCP-provided ones. `/help` also lists the available commands. A few commands vary by platform and plan, so your list may differ from a colleague's.